Half-finished fixes have bothered Oluwaseun for years: a teammate calls a change complete while the automated checks still fail, or nobody can trace it to the original report. Now that he is handing a Slack bug report to Claude, he wants the end point stated up front.

A Claude Tag bug-fix prompt can include a definition of done, a sentence that says what must be true when the work is finished. It gives the session a finish line that it can check itself against. Oluwaseun adds one at the end of his message:

```text
@Claude in acme/data-pipeline, reproduce the bug in this thread, fix it, and open a draft PR. Done means CI is green and the PR links back here.
```

His definition has two conditions: CI is green, and the pull request links back to the thread. The channel needs a code connection such as GitHub.